**Perceived wait versus worst-case wait**

Two separate problems affect a user waiting on a Claude API agent. The first is an empty screen, which can be filled earlier even though the task finishes no faster. Streaming and showing UI while the model thinks address that one. The second is a runaway task, which needs a ceiling, and a turn cap, a last-call message and a timeout supply it nearly for free. In the sweep recorded in the Claude Cookbook's latency optimization guide (November 2, 2026), a 60-second timeout would have ended none of 15,172 task runs, so both sets of levers stayed on.